Before a furniture manufacturer lets Claude read its production schedule, the developer must tell a colleague which safeguard handles which risk. He had been describing the whole link as "encrypted" and leaving it there.

An MCP tunnel in Claude Enterprise, the link from Anthropic to MCP (Model Context Protocol) tool servers in a company's network, has three layers with separate jobs. First, the tunnel client makes an outbound TLS connection and authenticates it with a connect token, so clients lacking a valid token don't receive the tunnel's requests. Second, a TLS session encrypts traffic from Anthropic to the company's proxy, so networks and systems in between can't read or change MCP payloads. Third, OAuth sign-in on each MCP server blocks unauthorized tool use by traffic that has already reached that server. The tunnel doesn't authenticate to the servers, so he must require OAuth on the schedule server himself.